During testing, a support engineer approves the app at Zoom and lands on a page that rejects him with a two-word message. He is running the Hello World Zoom App from the Zoom plugin, a partner-built Claude plugin in anthropics/knowledge-work-plugins, and the message comes from its `/auth` OAuth callback:

```javascript
if (state !== req.session.state) {
  return res.status(403).send('Invalid state');
}
```

The 403 means that the `state` in the query string differs from the one `/install` stored in the session. When the two match, the route exchanges the authorization code for tokens by POSTing to `https://zoom.us/oauth/token` with `grant_type` set to `authorization_code`, plus `code`, `redirect_uri` and `code_verifier`. It authenticates with this header:

```javascript
'Authorization': 'Basic ' + Buffer.from(
  `${process.env.ZOOM_APP_CLIENT_ID}:${process.env.ZOOM_APP_CLIENT_SECRET}`
).toString('base64')
```